**How to find your Primary Owner, and which requests need one (Claude Team and Enterprise plans)**

A few actions in a Claude Team or Enterprise organization can be taken only by the Primary Owner, the role with the widest set of permissions. Follow these steps when you think your request is one of them.

1. **Check whether the request really needs the Primary Owner.** Three actions do: provisioning new seats, requesting a data export, and requesting a transfer of Primary Ownership. Owners, Admins and Users cannot do any of the three.

2. **Send other billing work to an Owner if that is easier.** Viewing invoices, paying them, and adding or modifying billing methods are open to Owners as well as the Primary Owner. Admins and Users cannot handle these tasks, so an Admin is the wrong person to ask about an unpaid invoice.

3. **Look up who holds the role.** Go to Settings > Account, where you can check who your organization's Primary Owner is.

4. **Direct the request to that one account.** An organization can have only one Primary Owner, which means no second Primary Owner exists to take the request. An Owner cannot stand in for these three actions either.

When you work out how many seats to ask for, include the Primary Owner in the count. The Primary Owner seat uses one of the plan's licenses.